**Everything looks stopped, but the migration was refused**

A server that exited uncleanly is still treated as running until 20 seconds have passed, which can cause a quick retry of a self-hosted Claude Managed Agents upgrade to be turned away. Nothing in the database has been altered when that happens. Give it the 20 seconds, go back to the upgrade step called "Stop running work", and confirm that no server is left up. The log line that identifies this case is `servers of another release are still running`.